**Making a new listener linkable in the UI**

So that the interface of Anthropic's email-agent demo can easily parse and link a freshly written listener file, Claude reports it in a fixed markdown form and then lists in bullets what the listener will do. For a file named `boss-urgent-watcher.ts`, the reference reads:

```markdown
Created listener: [listener:boss-urgent-watcher.ts]
```

The general form, specified by the listener-creator skill in the claude-agent-sdk-demos repository, is `[listener:filename.ts]`.